**Organization resources and Managed Agents resources in one Terraform configuration**

The Anthropic Terraform provider manages organization-level objects on the Claude API, such as workspaces, and also Claude Managed Agents resources, which live inside a workspace. A configuration that handles both kinds uses two `provider "anthropic"` blocks, and each block gets only the access it needs.

The first is the default block, which has no alias. Any resource that lacks a `provider` line falls to it. When you run Terraform at a terminal, this block picks up the active `ant` CLI profile, so the active profile should be a workspace login. Run `ant profile activate default`, or run `ant auth login --profile default` if no profile called `default` exists yet.

The second block carries an alias, and its `profile` argument names the organization-level profile. It is not allowed to set `workspace_id`. Every organization resource or data source points at it explicitly:

```hcl
# The profile from `ant auth login --profile admin --scope org:admin`.
provider "anthropic" {
  alias           = "admin"
  organization_id = var.organization_id
  profile         = "admin"
}

resource "anthropic_workspace" "research" {
  provider = anthropic.admin
  name     = "research"
}
```

Managed Agents resources under the default block land in whichever workspace that block's credential acts in. That workspace has to exist before you run a plan. The `research` workspace created above therefore can't receive Managed Agents resources in the same apply; a workspace that Terraform itself creates calls for a second configuration.